# Deciding Whether to Set an Expiry on a Files API Upload

The Claude Files API stores files that Messages API requests reference by `file_id`. At upload time a developer chooses between a file that lasts until deletion and one that expires. The upload parameter `expires_in_seconds` makes that choice, and it can't be changed afterwards.

**Leave the expiry off when the file's useful life is open-ended.** A file with no expiry persists until it is deleted. This also fits a file needed for longer than 90 days, since the parameter's ceiling is 7,776,000 seconds. Deleting the file later costs nothing, as upload, list and delete operations are free.

**Set an expiry when the end date is known.** The value is a whole number of seconds counted from the upload, with a minimum of 3,600 (1 hour). In TypeScript, with `@anthropic-ai/sdk` 0.119.0 or later and no beta header, a one-day file looks like this:

```typescript
import Anthropic, { toFile } from "@anthropic-ai/sdk";
import fs from "fs";

const client = new Anthropic();

const temporary = await client.files.upload({
  file: await toFile(fs.createReadStream("report.pdf"), undefined, {
    type: "application/pdf",
  }),
  expires_in_seconds: 86400,
});
console.log(`Expires at: ${temporary.expires_at}`);
```

The `expires_at` field on the result reports the expiry time.

**Cover the whole period of use.** A message that references an expired file fails, and the expiry cannot be extended. If requests will keep arriving for three days, a one-day expiry breaks the later ones.

**Do not treat expiry as proof of deletion.** Expiry is not a guaranteed-deletion control. Anthropic's guidance under "File expiration" at `https://platform.claude.com/docs/en/build-with-claude/files.md` should be read before expiry is relied on for data handling.